Only two of 24 tool names carry the suffix `_create` in the Claude marketplace entry for interacting with church data. The suffix is attached to form submissions in `people_form_submissions_create` and to notes in `people_notes_create`. None of the tools prefixed `groups_` has it. The entry in question is Planning Center, which connects Planning Center accounts to Claude.